**Practice-Area Intake Templates in Claude for Law School Clinics**

Claude for Law School Clinics is the `legal-clinic` plugin in Anthropic's claude-for-legal GitHub repository. It serves clinics where law students, supervised by clinical professors, provide free legal services to people who cannot afford representation. One of its skills, `/client-intake`, draws on intake templates, which are question sets written for a particular area of practice.

The templates are kept in this folder:

```
legal-clinic/skills/client-intake/references/intake-templates/
```

The folder holds one file for each practice area that the clinic handles. Its README lists four such files: `immigration.md`, `housing.md`, `family.md` and `consumer.md`.

Template content comes from the clinic itself. At cold-start, the plugin's initial setup, the templates are populated from the intake form or forms that the supervising professor supplies. A professor may provide none, and in that case `/client-intake` uses the default question sets in Step 2 of `client-intake/SKILL.md`.

Each template has three ingredients. It states the questions to ask, it puts them in the order in which they should be asked, and it adds notes on sensitive handling. The README's example of such a note concerns criminal history in an immigration intake: the interviewer should explain why the question is being asked.

As with everything else the plugin produces, output from the skill is a draft for student analysis and attorney review.